A finance team looking for credits to buy before developers start on Claude Platform on AWS will find none. The service meters consumption hourly and charges for it afterward, once a month, on the customer's AWS bill through AWS Marketplace. The unit used to express that consumption is the Claude Consumption Unit (CCU). It measures what was used, which is why no prepaid pool, running balance, or committed amount of CCUs exists.